**Q: I keep running into "service account" while poking around the Claude API's organization endpoints. Is that just another user on our team?**

It isn't a person. In the Claude API, a service account is a named non-human identity that exists within the caller's organization. The name `ci-deploy-bot`, used in the example response of the Get Service Account endpoint, illustrates the idea. Service accounts have IDs that start with `svac_`, and they are represented by the `BetaServiceAccount` object. To read one, call the beta organization endpoint `GET /v1/organizations/service_accounts/{service_account_id}` with an OAuth access token that has the `org:admin` scope. An Admin API key will not be accepted there.